Edits to a `.pptx` file do not show up in rendered slide images until the PDF has been regenerated from the edited deck, since `pdftoppm` reads the PDF. Rerunning `pdftoppm` alone after a fix is therefore not enough. For that reason Anthropic's pptx skill (anthropics/skills) directs Claude to repeat the whole four-command conversion after fixes:

```bash
python scripts/office/soffice.py --headless --convert-to pdf output.pptx
rm -f slide-*.jpg
pdftoppm -jpeg -r 150 output.pdf slide
ls -1 "$PWD"/slide-*.jpg
```